Kofi is the only developer at a nonprofit, and his TypeScript agent that summarizes volunteer reports still depends on `@anthropic-ai/claude-code`. He has an afternoon free and wants an ordered checklist so that he doesn't leave the project half moved.

His target is the Claude Agent SDK, the renamed Claude Code SDK. A TypeScript or JavaScript migration goes in this order. First he removes the old package and installs the new one:

```bash
npm uninstall @anthropic-ai/claude-code
npm install @anthropic-ai/claude-agent-sdk
```

Next he changes all imports to `@anthropic-ai/claude-agent-sdk`. He then checks `package.json`, and if the old name is still listed, he replaces it and updates the version range, for example from `"^0.0.42"` to `"^0.3.0"`. Last, he reviews the v0.1.0 breaking changes, such as the SDK no longer using Claude Code's system prompt by default, and edits his code where needed.